**Decision guide: where to go from Claude Opus 4.6**

A project running on the legacy Claude Opus 4.6 has four current models to consider. Capacity does not separate them: Claude Fable 5.2, Claude Opus 5.6, Claude Sonnet 5.6, and Claude Haiku 5.5 all have a 1M-token context window and 128K maximum output on the synchronous Messages API. Prices below are input / output per million tokens.

**Is price the main concern?** Claude Haiku 5.5 starts from $0.10 / $0.50. Claude Sonnet 5.6 costs $2 / $10, Claude Opus 5.6 costs $4 / $20, and Claude Fable 5.2 costs $8 / $40.

**Does recent knowledge matter?** Compare reliable knowledge cutoffs, the dates through which a model's knowledge is most extensive and reliable. Claude Opus 5.6 and Claude Sonnet 5.6 reach October 2026. Claude Fable 5.2 and Claude Haiku 5.5 reach June 2026. Claude Opus 4.6 sits at May 2025, with training data extending to August 2025.

**How is thinking handled?** Adaptive thinking lets the model choose how much to think, steered by the effort parameter. It is always on for Claude Fable 5.2, Claude Opus 5.6, and Claude Sonnet 5.6. Claude Haiku 5.5 supports adaptive thinking without the always-on label.

**Does the code rely on the default effort?** On the Claude API, effort defaults to `high` for Claude Opus 4.6 and Claude Fable 5.2. It defaults to `medium` for Claude Opus 5.6, Claude Sonnet 5.6, and Claude Haiku 5.5.

**Will prompts still fit?** The current tokenizer, introduced with Claude Opus 4.7, holds roughly 555k words in 1M tokens, whereas Claude Opus 4.6 holds about 750k. Very long prompts need a fresh count before the move.